**`--type`: the CLI form of the event filter**

`--type` is the CLI option that restricts a listing of a Claude Managed Agents (beta) session's past events to specific event types. Note the singular spelling, since the other interfaces use a plural:

| Interface | Filter name |
|---|---|
| CLI | `--type` |
| curl | `types[]` |
| Python SDK | `types` |
| C# and Go | `Types` |

All four do the same job when you list event history.